**A tool call that nobody on the team wrote**

Dmitri added a JSON Schema to his recipe app's agent so that it returns ingredients and steps as data. Reading the debug log afterward, he finds a call to a tool that appears nowhere in his code, and he starts searching his dependencies for it.

The call is named `StructuredOutput`, and it belongs to structured outputs in the Claude Agent SDK. Whenever `outputFormat` (TypeScript) or `output_format` (Python) is set on `query()`, the message stream carries this tool call even though the developer never defined it. Claude Code adds the tool to the session, and the agent calls it to return its answer. Dmitri doesn't have to write or register anything for it. He reads the validated recipe from `structured_output` on the result message, and he can skip `StructuredOutput` calls in his log so they don't look like steps the agent chose.